**Handing recurring code review to an unattended agent**

A repository keeps changing between review passes, and those changes can bring in issues that no earlier review flagged. One way to cover that gap is an agent that reads the code on a schedule you set, works with nobody watching, has no write tool, and answers with a schema-validated verdict and findings that other programs can parse. The Claude Cookbook shows how to build exactly this with the Claude Agent SDK for Python, in the recipe titled "Build a scheduled repository reviewer", dated August 26, 2026.